A project looks healthy when its riskiest assumption can be tested in less than 6 months (Early Go/No-Go), when several different outcomes would count as success (Multiple Candidates), when one failed assumption leaves another route open (Graceful Degradation), and when high-risk assumptions are spread evenly over the timeline (Risk Distribution). These four signs are the green lights that Claude checks for in Phase 4 of the Risk Assessment and Assumption Analysis skill, found in the Bio-Research plugin from Anthropic.